**Reply on arrival, not on idle**

If approvals are collected only after the agent stops, some may go unanswered. In Claude Managed Agents, which is in beta, this happens when the session has async tools: a call held for confirmation does not prevent the agent from pursuing other tasks, and so the session might not go idle at all. The fix is to answer at the moment the paused call shows up on the event stream, quoting the ID of its tool-use event. The signal you should not count on in these sessions is `session.status_idle`.